**disableWorkflows in managed-settings.json**

`disableWorkflows` is the managed setting that disables Claude Code dynamic workflows across an organization. Dynamic workflows let Claude run large engineering tasks in a single session, and they are on by default for a Claude Enterprise organization. Add the setting to `managed-settings.json`:

```json
{
  "disableWorkflows": true
}
```

An owner can reach the same organization-wide result by going to Organization settings > Claude Code and toggling Workflows off.